**My page is plain HTML and I'd rather skip npm. Which script tags do I need to get Zoom's Client View running?**

Six tags load Client View, the full-page meeting interface of the Zoom Meeting SDK for Web, from the CDN. Five vendor scripts from `https://source.zoom.us/{VERSION}/lib/vendor/` come first, and the meeting script follows them. The Client View skill in the partner-built Zoom plugin (anthropics/knowledge-work-plugins) lists them in this order, with `{VERSION}` as a placeholder for the version:

```html
<script src="https://source.zoom.us/{VERSION}/lib/vendor/react.min.js"></script>
<script src="https://source.zoom.us/{VERSION}/lib/vendor/react-dom.min.js"></script>
<script src="https://source.zoom.us/{VERSION}/lib/vendor/redux.min.js"></script>
<script src="https://source.zoom.us/{VERSION}/lib/vendor/redux-thunk.min.js"></script>
<script src="https://source.zoom.us/{VERSION}/lib/vendor/lodash.min.js"></script>
<script src="https://source.zoom.us/zoom-meeting-{VERSION}.min.js"></script>
```

Note that the last URL has a different shape: the version is part of the file name rather than a folder.